**A conversation about an inherited budget file**

Priya had taken over a budget workbook from a colleague who had moved to another team, and she brought her laptop to Tomás's desk.

"There's a tab for each department and a tab that rolls them all up," she said. "The roll-up cells pull from the other tabs, and half the formulas have more formulas tucked inside them. Does Anthropic make anything for working with Excel files?"

"Claude for Excel," Tomás said. "You'll also see it written as Claude in Excel. Both names mean the same product. You install it, and then you can use Claude with your workbooks."

Priya scrolled through the roll-up tab. "My worry is that it would only make sense of one sheet. Nothing here means much unless you know which other tabs feed it."

"It understands the whole workbook," he said. "That includes the dependencies between multiple tabs, like your department sheets feeding the roll-up. It also includes nested formulas, which is the name for those formulas inside formulas you mentioned."

"Is there an introduction somewhere? I have a meeting in twenty minutes."

Tomás pointed her to Claude Academy. "Look under Tutorials for 'Getting started with Claude in Excel'. It's one you watch, it's about Claude for Excel, and it runs 7 minutes, so you can finish it before your meeting."

She wrote down the title and went back to her desk to watch it.